# How to account for the self-hosted Agent Proxy's own traffic to Anthropic

Part of the traffic leaving a self-hosted Agent Proxy for Claude Code comes from the proxy itself rather than from a session's programs. Work through these steps to identify it.

**1. List the running proxy's API calls.** The proxy calls the Anthropic API on its own behalf for four tasks:

- Getting short-lived tokens with its key, the Agent Proxy key that identifies it to Anthropic
- Redeeming runners' and sessions' credentials for Anthropic tokens, which the Anthropic API accepts directly
- Sending a heartbeat about every 30 seconds, with details such as a random ID and its version
- Fetching the certificate authority (CA) certificate for the GitHub relay

The running proxy calls no other Anthropic address for itself, and it sends no telemetry.

**2. Note what redemption carries.** A redemption call can include the request's unredacted path, minus the query string. When a runner registers, the call carries the secret that the runner starts with so that Anthropic can check it. Separately, one check (a description of traffic sent before forwarding) can cover a session's connections to the Anthropic API, and it contains no headers.

**3. Add the installation traffic for your platform.** The proxy has its own Claude Code, whose traffic is separate from the running proxy's calls.

| Platform | Traffic |
| :- | :- |
| VM and Kubernetes | The proxy's Claude Code downloads the proxy's binary from the Anthropic API |
| VM | That Claude Code is installed and updated from `claude.ai` and `downloads.claude.ai` |

**4. Allow for diagnostics.** The proxy's `doctor` command also checks that it can reach `downloads.claude.ai`, so expect a connection to that host when the command runs.